Tooltips on a results page for a movie-quote trivia bot keep breaking. The developer escapes table cells, but she pastes case text straight into `title="..."`, and every line of dialogue containing a double quote ends the attribute early.

For custom pages built beside `report.html`, the Claude API eval and hillclimb workflow has a script generate the page and pass every value through one escape function, as the lite report builder `build-report-lite.mjs` does. Escaping applies in text and in attributes, because everything read from disk counts as data. A JavaScript function of her own could look like this:

```js
const esc = (v) => String(v)
  .replace(/&/g, "&amp;").replace(/</g, "&lt;").replace(/>/g, "&gt;")
  .replace(/"/g, "&quot;").replace(/'/g, "&#39;");

const cell = `<td title="${esc(caseText)}">${esc(caseId)}</td>`;
```

Both the tooltip and the visible id go through `esc`, as does every tag, diff and model output.